WorkQueueStats and StopWork are the two environment endpoints in Claude Managed Agents (beta) that serve self-hosted work. Both authenticate with the `x-api-key` header.

```
GET  /v1/environments/{environment_id}/work/stats
POST /v1/environments/{environment_id}/work/{work_id}/stop
```

The `GET` call, WorkQueueStats, reports the work queue's depth, its pending work and its workers. The `POST` call, StopWork, stops a work item that has been claimed, identified by `work_id`.